**Years of writing docstrings taught me that one-liners are best. Same rule for the tools I hand to Claude?**

The opposite holds for Claude API tool definitions. Take this one:

```json
{
  "name": "get_stock_price",
  "description": "Gets the stock price for a ticker.",
  "input_schema": {
    "type": "object",
    "properties": {"ticker": {"type": "string"}},
    "required": ["ticker"]
  }
}
```

It is too brief, and `ticker` has a type and nothing else, which leaves Claude with many open questions about the tool's behavior and usage. A good version explains four things: what the tool does, when to use it, what data it returns, and what `ticker` means. For example, it says that the tool returns the latest trade price in USD, that it suits questions about a specific stock's current price, and that `ticker` is a symbol such as AAPL for Apple Inc. Aim for at least 3–4 sentences.